**The three review questions for Claude for Nonprofits drafts**

Claude for Nonprofits, used in Claude Cowork, can take a draft up to the point of sending. Before you send it, ask three questions:

1. **Is each claim sourced?** Every figure and claim should have a source you can check.
2. **Is each gap marked?** Look for a bracketed placeholder wherever a figure, name, or date is missing.
3. **Is any fact stated that you didn't provide?** If so, ask Claude for the source.